Every pull request on Elena's team has to follow the same layout, and she is tired of explaining that layout over and over. She would like to teach it once and have it applied each time.

Anthropic's Claude Code Level 1 workshop, "From Ticket to Pull Request," has attendees do this by writing their first skill. A skill is how the workshop has people capture something they repeat; one of its habits is to turn what you repeat into a skill. Here the skill teaches Claude Code the team's pull request format. Attendees then use that same skill to open the pull request for the ticket they have been working on. Elena would finish the 90 minutes with a skill she wrote herself.